**Q: Our product can't live without client-side compaction. Does keeping Claude's earlier reasoning valid mean ripping it out?**

It doesn't. Preserved thinking, on models such as Claude Fable 5.1 and Opus 5.5+, invalidates thinking blocks that come after a change to already-sent history, and client-side compaction is such a change. Yours counts as a deliberate edit, like a user-invoked reset that starts a new conversation.

Deliberate edits are replaced by their append-only form, meaning a version that leaves what was already sent unchanged. Some edits have no such form yet. In that case, measure the edit first, using the `thinking-binding-controls-2026-08-01` beta header with `prefix_mismatch_behavior` set to `"drop_block"` on a test slice, and then decide what to do with it. Outright removal is the fix for accidental edits, such as a stray timestamp.